A new backend hire, Tomás, has just opened Claude Code in a repository he barely knows. He wants help fixing a bug in the billing module, but he worries that the agent might run something dangerous while he is still reading its last reply.

The permission mode called default suits him. Permission modes in Claude Code control how much Claude may do without asking, and in default mode Claude asks before it makes a risky edit or runs a risky command. Tomás gets a chance to decide on those steps before they happen. If the session is in another mode, he presses Shift+Tab, which cycles through the modes, until default is selected. Should he want to approve a complete proposal before anything at all changes, the plan mode in the same Shift+Tab cycle does that.